Thinking depth on new Claude models stopped being a job for `budget_tokens` on February 5, 2026. Its replacement is a setting that weighs how thorough a response is against how efficient it is, and so governs token usage. That setting first appeared in beta for Claude Opus 4.5 on November 24, 2025, then dropped its beta header requirement and gained Claude Opus 4.6 support on the February date. It is called the effort parameter.